**Is the Azure CLI needed for Claude in Microsoft Foundry?**

Three things are always required to use Claude in Microsoft Foundry: an active Azure subscription, access to the Foundry portal at https://ai.azure.com/, and an Azure role-based access control (RBAC) role for the Foundry resource, for example Cognitive Services User or Foundry User. The Azure CLI is an optional fourth item. It can produce tokens for Microsoft Entra ID, Microsoft's identity service:

```bash
az account get-access-token
```

Ruby has a case where the optional tool becomes necessary. The SDK itself is installed with `bundle add anthropic`. For Entra ID authentication, the Ruby client receives a token provider, and the provider that Anthropic shows for Ruby gets its tokens from the Azure CLI. A machine that uses that provider must have the Azure CLI installed.

In TypeScript, the Entra ID addition at install time is a library. The first command installs the dedicated Foundry SDK, and the second installs the Azure Identity library:

```bash
npm install @anthropic-ai/foundry-sdk
npm install @azure/identity
```

Rust also adds dependencies. Its base setup enables the `foundry` feature and adds `tokio`, and Entra ID calls for three more crates:

```bash
cargo add anthropic --features foundry
cargo add tokio --features macros,rt-multi-thread

# Entra ID authentication
cargo add anyhow azure_core azure_identity
```

For PHP, the install is a single Composer command that pairs the Anthropic SDK with Guzzle at the `^7` constraint:

```bash
composer require "anthropic-ai/sdk" "guzzlehttp/guzzle:^7"
```